**Starting the text of an MCP group charter**

Drafting a charter for a sponsored Model Context Protocol (MCP) working group or interest group begins from existing text with placeholders in it. The author puts a copy of that text into the new charter file, then swaps each placeholder for the group's real information. The text to copy sits in the `modelcontextprotocol/modelcontextprotocol` repository on GitHub, at this path:

```
.github/CHARTER_TEMPLATE.mdx
```